**A support engineer asks:** A colleague pasted a `claude_file_...` ID into a ticket. I called the Claude Compliance API file endpoints with it and got a 400 about the format. Does that mean the file is gone?

**Answer:** A 400 `Invalid claude_file_id format` or `Invalid claude_gen_file_id format` response is about the shape of the ID in the path: it isn't in the form that endpoint accepts. A deleted or nonexistent resource usually shows up as a 404 that names it.

First confirm the endpoint. `/v1/compliance/apps/chats/files/*` accepts `claude_file_...` IDs and rejects `claude_gen_file_...` ones, so yours is in the right place. That leaves an ID that was truncated or altered along the way. Copy it again from the API response that returned it instead of from the ticket, then resend.